**Q: Can I validate my eval trace files without rendering the whole HTML report? I'm using the claude-api skill's report builder.**

Yes. The full builder, `build-report.mjs`, has a `--check` flag that runs the trace lint and skips rendering:

```
build-report.mjs <flow> --check
```

Here `<flow>` stands for your eval flow, whose files live under `.claude/hillclimb/<flow>/`. Traces are the saved conversations that the viewer shows in its Transcripts tab, and the lint checks them.

The flag is useful when transcripts show up as one giant blob, lose turns, or display `{"type": "tool_use", ...}` literally, all signs that the runner's trace writer emits the wrong format. Run the check after changing the writer, then do a normal build to refresh `report.html`.